**MCP checks in `claude plugin validate`**

`claude plugin validate` examines more than the manifest's fields: it also checks every MCP server entry that a Claude Code plugin declares. It covers three places where an entry can appear, namely the `.mcp.json` file, a `.json` file named by the manifest's `mcpServers` key, and an inline definition in `plugin.json`. These MCP checks require Claude Code v2.1.281 or later.